An appliance-repair helpdesk attaches a thick service manual to each conversation with Claude. To see how caching behaves from one turn to the next, the Java developer has been logging request timings and guessing from them.

Cache diagnostics on Claude Platform is the feature aimed at this. In the Anthropic Java SDK it is non-beta and runs on `client.messages()`. Two pieces are involved. The block to be cached, here the manual, carries a `CacheControlEphemeral` marker. Each request after the first is then linked to the earlier response by setting that response's id on the `DiagnosticsParam` builder. In this code, `previous` is the earlier response.

```java
// first turn
.diagnostics(DiagnosticsParam.builder().previousMessageId((String) null).build())

// later turns
.diagnostics(DiagnosticsParam.builder().previousMessageId(previous.id()).build())
```

The `(String)` cast on the first turn is required, because an uncast `null` makes the call ambiguous.